**Two threads, one half hour, one charge**

If two threads of a Claude Managed Agents (beta) session are both active through the same 30 minutes, the session counts 30 minutes of running time, not 60. Overlapping activity from concurrent threads is counted a single time at the session level. At the $0.08 USD hourly list rate, that half hour adds 4 cents to list cost. The session field holding this running time, in seconds, is `usage.active_seconds`.